New to her job at a neighborhood music school, Rosa has a grant report due, a job posting to write and pages of meeting notes to condense. She has a seat in the school's Claude account but wonders which tasks are welcome. The school's policy follows the example in Claude Academy's nonprofit tutorial for Team and Enterprise plans, and all three tasks are encouraged. Drafting and editing covers grant proposals and reports, donor appeals and acknowledgements, newsletters, board memos and job postings. Summarizing and analyzing covers meeting notes, survey results, and research and policy scans. Two conditions apply: a person reviews anything before it leaves the organization, and Rosa omits names and identifiers that the task doesn't need. Her grant report and job posting therefore get human review before going out.